The Activity Feed of the Claude Compliance API stopped returning file names, project document names, and artifact titles on September 24, 2026. On file, project document, and artifact activities, `filename` and `title` became always empty or omitted, even for activities recorded before that date. A name or title could still be looked up by the ID on the activity, using a Compliance Access Key with the `read:compliance_user_data` scope.